**I built a Claude artifact that pulls from my connected apps. When I share it, coworkers will see my data through my connection, correct?**

Generally no. A shared Claude artifact that pulls from connected apps uses the viewer's connections, not yours. If a coworker can't access one of the data sources, that part of the artifact shows them an error instead of your data.

There is one exception: a Claude Data dashboard shared with live sharing, which is in beta. That kind of dashboard shows people in your organization results from your connection. For any other artifact, expect each viewer to see only what their own access reaches.